Both storage settings, **Sealed Safety Data storage** and **Safety Case and Transcript storage**, should still show your Amazon S3 bucket before you retry certain failed saves of an Enterprise Frontier Safeguards (beta) workspace. The errors in question say that Anthropic can't check the bucket's setup, or say only that workspace settings failed to update. Confirm the two selections in the Claude Console and save a second time. If that save ends in the same error, contact your Anthropic account team.